**A prompt before tidying shortcuts on Windows**

Owen, an IT technician, asked Claude Code to clean up a cluttered folder on a Windows machine. Partway through, a permission prompt appeared before a command that would remove several stale shortcuts, and he wondered whether his setup had broken.

Nothing was wrong. On Windows, Claude Code 2.1.341 (December 9, 2026) changed Bash commands to ask before they write, move or delete two kinds of file: shortcuts (`.lnk`) and system files.

All three actions are covered, so creating a `.lnk` file or moving one to another folder triggers the question just as deleting it does. Owen reads the command in the prompt, checks which shortcuts or system files it touches, and then approves or declines it.